A cloud administrator is asked to support a document search project. The developers want Voyage AI's embedding models, and the company already does its machine learning work on AWS.

Deployment through AWS Marketplace fits. The Claude documentation used in the Claude Cookbook guide "Retrieval augmented generation" (July 2, 2024) gave these steps for deploying a Voyage model:

1. Subscribe to the model on AWS Marketplace.
2. Select the model and agree to the terms.
3. Obtain the Product ARN, the identifier used to deploy the model, for the region.
4. Create a JupyterLab space in SageMaker Studio.
5. Use Voyage's notebook to deploy the model with that ARN.

The ARN from step 3 is the value the notebook needs in step 5, so the administrator should take the one for the region being used. These steps reflect the process as documented in July 2024.